When the settings of a Claude Code session change, the Compliance API feed (`GET /v1/compliance/activities`) can show which fields the update included, through an optional list of field names called `updated_fields`. The list is part of the activity whose type is `ccr_session_updated`. This excerpt describes an update that included two fields:

```json
{
  "type": "ccr_session_updated",
  "session_id": "cse_01HX...",
  "updated_fields": ["add_tags", "remove_tags"]
}
```